"What is this supposed to do for us?" asks the head of a construction firm's project office, who keeps learning about slipped dates too late. An analyst has proposed adding the Adobe Workfront plugin from the Claude marketplace, and he wants the stated purpose before agreeing. The listing gives it in one sentence: "Make Adobe Workfront a native part of your AI workflow — an AI-powered work management agent that helps you stay on top of deadlines, surface risks, and move work forward faster." The three benefits named there are keeping up with deadlines, bringing risks to light and advancing work more quickly. The first two match his complaint. These are the listing's own claims about the plugin, so the analyst presents them to him as the listing's description.